During code review on a veterinary clinic's appointment tool, a reviewer flags what looks like a bug. One function starts a Claude agent run by passing a plain ID string, while another passes a small object with a number in it. She asks which one is wrong.

Neither is. When a Claude Managed Agents session is created with `POST /v1/sessions` (beta header `managed-agents-2026-04-01`), the `agent` field accepts both shapes. The first is the bare agent ID:

```json
"agent": "agent_abc123"
```

The second is an object that names a version of the agent:

```json
"agent": { "type": "agent", "id": "agent_abc123", "version": 1 }
```

The object carries a `type` of `agent`, the `id` and the `version`, so it suits the function that needs to state a version in the request. In both shapes, the ID must belong to an agent created earlier with `POST /v1/agents`.